**"Approve all" button for pending tool calls: one request or many?** *I'm building a review screen on self-hosted Claude Managed Agents, where three approvals can be waiting at once.*

Send three requests, each carrying a single `user.tool_confirmation` event. A self-hosted server responds with a `400` error when a confirmation shares a request with another confirmation. It does the same when the confirmation is sent alongside a message or a tool result, so a reviewer's comment also needs a separate request.

The exception is a session with async tools, where this limit doesn't apply. For every other session, have the button loop over the pending approvals and submit them one at a time.